Three consulting clients, each with an MCP server behind an MCP tunnel in Claude Enterprise, ask the same contractor whether their OAuth login needs extra work.

The coffee roaster's authorization server (its identity provider) is private, and its metadata lists internal hostnames, which is usual. Default sign-in from Claude fails there. The car-rental agency's server is public, but its source-IP allowlist blocks Anthropic's outbound IP addresses, so sign-in fails there as well. For both clients the remedy is to send Claude's calls to the authorization server through the tunnel too: add a route to that server, then complete either Tunnel OAuth configuration or split metadata.

The podcast network needs none of this. Its authorization server is public, publishes public endpoint URLs, and has no source-IP allowlist blocking Anthropic, so the contractor skips the setup for it.